The figure 5,000+ appears in a Claude marketplace listing as the number of static analyzers, tools that examine code without executing it, that one plugin brings together. By the listing's account, the scan covers a user's code and the dependencies it relies on, looking for CVEs (Common Vulnerabilities and Exposures, publicly known security flaws). The plugin described this way is Autofix Bot from DeepSource Corp.